A regional furniture retailer relies on a small security vendor for laptop monitoring. Its systems administrator, Kwame, wants that vendor's agent to see the code Claude Cowork runs locally, but the vendor's name isn't among those Claude Desktop accepts, such as CrowdStrike, SentinelOne, or Tanium.

Claude Desktop installs an endpoint detection and response (EDR) sensor package in the Cowork virtual machine (VM) only when it carries an approved vendor's signature, so the vendor has to be approved first. An EDR vendor that wants its sensor to run in the Cowork VM can apply to join the integration through Anthropic's form for EDR vendors.

Kwame has two things to do. He asks his vendor to submit that application, and, if the retailer has an Anthropic account team, he tells the team that he needs this vendor. The integration is in beta for Team and Enterprise plans.